A finance manager at a crypto fund has asked whether the wallet balances in her books agree with an outside view of the chain, and she wants to know what the answer will look like before she forwards it.

The tres-asset-balance-validation skill, part of the TRES Finance plugin for Claude Code, compares TRES wallet balances with DeBank and renders its report as both an interactive HTML file and a PDF. The report has five parts:

1. Summary cards with the overall counts.
2. A filter bar, which exists only in the HTML version.
3. One card per wallet, with its DeFi positions and regular tokens.
4. A list of skipped wallets, each with the reason it was not validated.
5. Notes & Caveats, covering sync lag, DeFi positions, native token aggregation, the price filter, and missing or untracked tokens.